**Which AWS account should be assuming my EFS bucket roles?**

*Reviewing `AssumeRole` events for the IAM roles from our Enterprise Frontier Safeguards S3 setup. What account ID should I expect?*

Expect the Anthropic AWS account that your setup file named. The setup files from the Claude Console name this account:

```
804820989669
```

For an Amazon S3 bucket used with Enterprise Frontier Safeguards (EFS, in beta on Claude Platform), every `AssumeRole` call into the IAM roles that your setup created should come from that named account. You find the calls in AWS CloudTrail **Event history** in `us-east-2`, whatever region the bucket is in. Don't mix this ID up with `915198916910`, the account ID that CloudTrail shows for Anthropic's calls to a customer-managed key.